**Comparison: the Quality page and the Supply Chain page**

A run of `supplier-escape-to-alternate-source`, the Claude for Manufacturing skill that moves from a supplier-caused defect to an alternate-source request for quote (RFQ), serves two audiences. The skill requires two distinct artifacts, "not one page with two sections."

| | Quality | Supply Chain |
|---|---|---|
| What it takes | The corrective action record | The supplier signal and the sourcing package |
| Contents | NCR (the written nonconformance), containment plan, 8D | RFQ, missing-items list, candidate suppliers with single-source risk flagged |
| Relation to the Quality Register | It is the Quality Register | It is never part of the register |
| How it is kept | Rows written by two member skills | Offered as a page in the conversation |

On the Quality side, `ncr-writeup` writes its own row and `root-cause-capa` writes its own, and each updates the site's register dashboard, supplier-caused flag included. The chain itself contributes no third write.

The candidate list on the Supply Chain side can reveal that a part has just one qualified supplier. When that happens, Claude is instructed to flag it loudly, since the skill treats it as the real finding and as usually more pressing than the package around it.

Beyond the two pages, a run yields a cover email for each supplier, plus an escape notification draft in cases where parts reached a customer.

Both sides share one delivery rule: each document is printed in full in Claude's reply. A saved copy in Word or Excel may accompany it, though never as `.txt`, and a file cannot replace the reply. The person reads the reply, so a document that exists only on disk has been neither seen nor checked.